A 3D-printing bureau is setting up an AI agent that repairs customers' mesh files. The agent will have to install geometry libraries and talk to the bureau's MCP server for order details, but the Java developer sees no reason for the workspace to have open network access.

For a Claude Managed Agents cloud environment, network access is set on the config through `BetaCloudConfigParams.builder().networking(...)`. Limited networking is expressed with `BetaLimitedNetworkParams`, and two flags keep the needed routes permitted:

```java
var environment = client.beta().environments().create(EnvironmentCreateParams.builder()
    .name("mesh-repair-env")
    .config(BetaCloudConfigParams.builder()
        .networking(BetaLimitedNetworkParams.builder()
            .allowPackageManagers(true)
            .allowMcpServers(true)
            .build())
        .build())
    .build());
```

`allowPackageManagers(true)` permits package managers, which covers the library installs. `allowMcpServers(true)` permits MCP servers, which covers the order lookups. These are beta classes in the Java SDK, and the call sits under `client.beta()`.